**Q: When a Claude skill gets turned off automatically, does the log say which skill and version it was, and who originally shared it?**

It can, through optional fields. A `claude_skill_auto_disabled` activity returned by the Claude Compliance API (GET `/v1/compliance/activities`) may include:

- `skill_id` and `skill_name`, identifying the skill that was turned off
- `skill_version`, the version the member had immediately before it was turned off, which is absent when that version isn't known
- `shared_by_user_id`, the member who shared the skill, for a skill that had been turned on because of a share

All four are optional and may be null, so a report built on this activity should not depend on any of them being filled in.